The egress gateway in self-hosted Claude Managed Agents needs attention in a rollback if you enabled it after upgrading. A rollback runs on the configuration files from before the upgrade, and those files don't have it turned on. Enable the gateway in the old files too. If you skip this, sandboxes regain the network access that they had earlier. TLS for the gateway is handled separately: it must be undone while the new release still runs.